**Q: We're building a SaaS product that other people will connect their Zoom accounts to. My understanding is that we need User OAuth and should store tokens in a database. Is that right?**

Yes. For a SaaS app serving other Zoom users, the `zoom-oauth` skill of the partner-built Zoom plugin in Anthropic's knowledge-work-plugins repository points to User OAuth, the `authorization_code` flow in which each user authorizes your app. Its production pattern is `examples/user-oauth-mysql.md`, which stores tokens in MySQL with encryption. The skill pairs that with `examples/token-refresh.md`, an automatic refresh middleware, since access tokens in this flow expire after 1 hour and are renewed with a refresh token. Its reading list for this case also includes `troubleshooting/redirect-uri-issues.md`, which helps fix what the skill calls the most common error.